`--format yaml`, passed without `-r`, is the setting that lets you watch a live `stream` command's events as they arrive in the Anthropic CLI (`ant`), the shell tool for the Claude API. The `-r` flag, short for `--raw-output`, prints string results unquoted and is left off here. This setting is for viewing events live; scripts that read a stream should use `--format jsonl`, since the `yaml` form of streams changes in `ant` 2.17.0.